An astronomy app sends subscribers a short Claude-written explanation of what is visible in the sky each night. Its developer tried writing one ideal paragraph per case and matching against it, but perfectly good explanations failed because they used different words.

A model-graded pointwise rubric fits this kind of output. It is a second Claude call that takes three things: the case input, a single output and a rubric. It returns a score with a short explanation. The method suits open-ended text such as summaries, explanations and drafted emails, where no single answer is correct but the quality criteria are clear. Here the input is the night's event data, the output is the paragraph, and the rubric lists concrete, checkable claims such as "the response names every event in the input." The judge should not be the exact model that wrote the paragraph.